The `linkedin-conversion-tracking-check` skill belongs to LinkedIn Ads Skills by PaidSync.ai, a Claude marketplace plugin. According to the listing, it checks that LinkedIn conversion tracking counts what the business counts. Among its checks are whether the Insight Tag and Conversions API are set up, and whether each conversion is enabled, typed, valued and attached to the right campaigns.